A fund accountant maintains the data service that an audit agent will connect to, and before agreeing to the hookup he wants to know which part of the agent reaches it and whether it could change anything there.

In the Statement Auditor managed-agent template from anthropics/financial-services, that part is the `reconciler` / Orchestrator tier. It uses the `nav` connector, and that connector is read-only. It is also the only one of the template's three tiers with a connector, since `statement-reader` and `flagger` have none. The tier's tools are `Read`, `Grep`, `Glob` and `Agent`; `Write` and `Edit` are not among them. It does not touch untrusted documents either. The template treats generated LP statements as untrusted, and only `statement-reader` handles them.